**Six strengths and one adjustable habit of current Claude models**

Claude is Anthropic's family of large language models. Its latest members are Claude Fable 5.2, Claude Opus 5.6, Claude Sonnet 5.6 and Claude Haiku 5.5. Anthropic names six areas in which current models excel, and they are easier to remember when grouped.

*Working through problems.* Reasoning and coding form the first pair. Tracing why a scheduling script double-books a meeting room calls on both.

*Coping with demanding input.* Long-context handling, image processing and multilingual tasks make up the second group. The context window is the amount of material a model can work with at once, and all four of these models have a window of 1M tokens. All four also accept text and images as input and produce text as output. A request that combines a lengthy equipment manual, a photograph of a control panel and a question in Portuguese touches all three strengths.

*Honesty.* The sixth item describes a quality of the answers and is not a type of task. Anthropic lists it among the strengths of current Claude models alongside the other five.

Response style is a separate matter from these strengths. Claude Fable 5.2, Opus 5.6, Sonnet 5.6 and Haiku 5.5 give engaging responses, which suit applications that need rich, human-like interaction, such as a conversational language-practice partner. Other products want fewer words. In that case the developer applies prompt engineering, the practice of shaping the instructions given to the model, to guide it toward the desired length. The equipment assistant above might be told, "Reply with the single step the technician should take next."